To give Claude the full business context for a task, one approach is to talk through the problem aloud, record it, and pass along the transcript. The same method begins by telling Claude that the user isn't technical but has a specific challenge, and asking to be treated as a product manager who understands the business problem deeply and wants to proceed step by step. Anthropic marketer Adam Ward described this as his way into Claude Code on August 24, 2026, under the heading "You don't need to code, you need to explain."